At a museum ticket desk, a staff member spends much of each shift looking things up in quinbook: which time slots exist for the afternoon, what a visitor ordered, whether a discount code is on file, and who a customer is. She wonders which of these lookups she could hand to Claude. The Quinbook plugin from the Claude marketplace has read tools, which retrieve information from the quinbook ticketing system, and its listing names four things they cover: slots, orders, coupons and contacts. Those match her four questions. The time slot question falls under slots, the visitor's purchase under orders, the discount code under coupons, and the customer record under contacts. She asks in plain language. Making changes is the job of a separate group, the plugin's write tools.